**Instructions that Claude loads when the task matches**

Some plugin instructions should apply when a request fits them, such as review steps when someone asks for a pull request review, and should also be runnable by name. A Claude Code plugin stores such instructions in a Markdown file whose frontmatter `description` lets Claude recognize the right moment. The file lives in a directory of its own:

```text
my-plugin/
├── .claude-plugin/
│   └── plugin.json
└── skills/
    └── review/
        └── SKILL.md
```

This component is called a skill, its file is named `SKILL.md`, and its directory goes under `skills/`.